Helping clinical curators make more sense of more data at the right time, without replacing expert human labor, is the stated goal of AI work on rare disease diagnosis at the Centre for Population Genomics. In this view, diagnosis can work at scale only if AI tools empower human expertise. Professor Daniel MacArthur set out the position in Anthropic's customer Q&A on the Garvan Institute, saying that tools like Claude combine complex kinds of information into forms experts can use at once and check easily against the evidence.